While wiring up an admin dashboard for a tutoring app, a junior developer tries to look up a student's record in the Claude API. He is unsure which value belongs in the URL: the app's database has several identifiers for each student, and he does not want to guess.

The Get User Profile endpoint of the Claude API takes exactly one path parameter, `user_profile_id`, a string. It is the ID of the user profile to fetch, where a user profile is the API's record of an entity that the platform serves, such as an end-user. These IDs have the form `uprof_...`, so he should pick the value that begins with `uprof_`. With an ID such as `uprof_011CZkZCu8hGbp5mYRQgUmz9`, the request line reads:

```
GET /v1/user_profiles/uprof_011CZkZCu8hGbp5mYRQgUmz9
```